`PermissionRequest` is a hook event in Claude Code; hooks run logic deterministically at points in the agent lifecycle. A hook on this event can route permission prompts to Slack, to WhatsApp or to Opus for review. When requests are routed to Opus through a hook, the pattern is to let the model scan them for attacks and auto-approve the safe ones.